Two copies of a credential-renewal worker serve an airport-shuttle dispatch assistant. Worker A reads a shuttle company's stored tokens and renews them. Worker B read the same tokens moments earlier, stalled for a minute, and is about to send them too.

B's request would end that company's Linked billing connection on Claude Platform, because a refresh token resent more than 30 seconds after first use does exactly that. Refresh each customer's OAuth tokens from one service, with one refresh at a time for each customer. Replicas need a shared lock, and its span matters: take it before reading the customer's stored tokens and hold it until the new ones are stored. Under that lock, B would have read only after A finished and would see the current refresh token. Claude Platform OAuth is a Beta Service.